**Q: Does the Corp Dev tear sheet in the S&P Global plugin show who owns the target?**

Only when the data exists. The Corporate Development (Corp Dev) template of the tear-sheet skill, part of the S&P Global plugin in the anthropics/financial-services repository, has an Ownership Snapshot as section 7. It appears if the tools return ownership data and is omitted if they return nothing. When present, it is a compact block with three items: founder/family control %, private equity (PE) sponsor details and institutional concentration. The template gives its reason for including the block: ownership structure directly impacts deal complexity and is relevant for integration considerations.